Four sets of rules at once (FINRA 2210, Reg BI, Section 206 and Rule 206(4)-1) apply to a firm that is both a broker-dealer and a registered investment adviser, known as a dual registrant. Only the last two govern a firm that is purely an SEC-registered RIA. Rule 206(4)-1 goes by the name Marketing Rule, and its reach covers advisers registered with the SEC or required to be. This mapping of firm types to rules comes from the Claude for Financial Advisors SEC compliance checklist, which describes the rules as of July 2026.